The IT administrator of a furniture hardware plant hasn't hooked any business system up to Claude yet. The quality team wants to trace bad hinges to a vendor and look for a replacement this week, and she asks whether they must wait for her.

They don't have to wait. The `supplier-escape-to-alternate-source` skill in the Claude for Manufacturing plugin requires no connector. Where they are connected, it reads Microsoft 365 and the ERP, which can be Oracle NetSuite or Infor M3. Otherwise it runs on pasted findings, uploaded drawings and file exports. The team supplies the nonconformance, which can be inspector notes, an inspection export or a customer complaint, and the drawing and specification as PDF. Anything further is whatever the three member skills, `ncr-writeup`, `root-cause-capa` and `supplier-quote-request`, read for themselves.